**Third-party app assessment: the Claude Console**

An IT reviewer filled in this questionnaire before approving the Claude Console, the web console for Claude Models on Google Cloud (Anthropic managed), in Google Workspace.

**1. How is the app identified?**
By client ID `713353885684-ipfv4m15r2hpjl35kb76napu1lghk3mc.apps.googleusercontent.com`, entered in the app search of the Google Admin console.

**2. Which Google scopes does it ask for?**
Three, and no others:

- `openid`
- `email`, which also appears as `https://www.googleapis.com/auth/userinfo.email`
- `https://www.googleapis.com/auth/claude.api`

**3. Can we hold it to those scopes?**
Yes. Under **Access to Google data**, **Specific Google data** lets the app request only what the administrator specifies. All three scopes have to be entered.

**4. What do the other options grant?**
**Limited** gives access to unrestricted Google services only, and it is the choice for an organization that restricts no Google services. **Trusted** reaches restricted and unrestricted services alike. The app still requests only the three scopes above, but **Trusted** places no such limit on it, so it is reserved for cases where neither other option can be used.

**5. Who applies the approval, and how soon does it work?**
An administrator with the **Service Settings** privilege applies it. Allow up to 24 hours for the change to take effect.

**6. What should users be told?**
On opening the Claude Console they might see a Google consent screen. They should select the account they use in the Google Cloud console. If the checkbox **See, create, edit, and delete your Anthropic-managed Claude Platform resources** is displayed, they must select it. Otherwise the connection fails and the Claude Console asks for another attempt.